**`workflow_run.status_running` depends on what paused the run**

`workflow_run.status_running` is sent, upon an accepted budget update in Claude Managed Agents (beta), to every workflow run that the budget paused. A run paused by an interrupt gets no such event and stays paused, including when the interrupt was sent while the session was at its cap. Continuing that run takes two steps in order: change or remove the budget, then send a `user.message` that asks the agent to continue its runs.